`anthropic-version: 2026-10-21` is one of two headers on Compliance API Activity Feed requests sent to `api.anthropic.com`. The other, `x-api-key`, holds the key.

```bash
curl --fail-with-body -sS \
  "https://api.anthropic.com/v1/compliance/activities?limit=1" \
  -H "x-api-key: $ANTHROPIC_COMPLIANCE_ACCESS_KEY" \
  -H "anthropic-version: 2026-10-21"
```

Two platforms work differently. On Claude Models on Google Cloud (Anthropic managed) and on Claude Platform on AWS, a client uses that platform's base URL and credentials in place of a key.